# When names and markup mislead: three Claude Code safeguards

A skill can appear under more than one name, two marketplaces can share a name, and plain text can be made to resemble system markup. Claude Code addressed one case of each in late September 2026.

## One skill, several names

A deny rule is a permission rule that blocks something, such as a skill. Claude Code 2.1.283 (September 25, 2026) widened two forms of it:

```
Skill(skill:<name>)
Skill(anthropic-skills:<name>)
```

The first form was changed to match the skill's alias and display name. The second was changed to also block that skill when Claude Desktop delivers it as a plugin.

## One name, two marketplaces

Plugin marketplaces are added with `claude plugin marketplace add`. A new marketplace may carry the name of one already added from a different source, and in that case the command replaces the earlier one. Claude Code 2.1.284 (September 28, 2026) improved the command to say when this happens and how to undo it. A developer who adds a fork of a team marketplace under the original name is told that the earlier entry was replaced.

## Text that imitates markup

Auto-memory supplies Claude with `MEMORY.md` and with recalled memory notes. In 2.1.284, loading was improved to neutralize two things in that content: invisible characters, and tags that imitate Claude Code's own markup. Both are neutralized before the content reaches Claude.